Workflows in Claude Code changed in two ways in version 2.1.323. First, a prompt that an app marks as not typed no longer reaches a workflow's agents as the user's request. Second, workflows that run in the desktop app's Code tab now pause when they meet a usage limit and continue after the limit resets. The pausing behavior was announced for the Code tab of the desktop app specifically.